Yuki clicked a sign-in link that her writing assistant showed her, but the page no longer worked. She asked the app for a fresh one, and Omar, who maintains the app, could find no "resend link" call.

The link came from an `agent.mcp_elicitation` event in Claude Managed Agents (beta) on Amazon Bedrock. That event appears on the session event stream when an MCP server needs the person who created the session to act, such as signing in at a link, and the client answers it with a `user.mcp_elicitation_response` event. When the person needs a new link, the client sends `accept`.

Sending `accept` does not guarantee a replacement. A new link arrives only if the MCP server asks again. Omar's app should send `accept`, keep reading the stream and show a new link if one comes, without promising Yuki that it will.